`@claude review`, posted as a top-level comment on a GitHub pull request, is the way to get a review on a draft or on a pull request from a fork. Code Review, the managed service in which Claude reviews pull requests, skips both kinds in its automatic reviews. A comment command does run on a draft, so feedback can arrive before the pull request is marked ready. For a fork, the commenter needs write access to the base repository and has to comment `@claude review` for each review.